The MCP Server Evaluation Guide in the mcp-builder skill of Anthropic's anthropics/skills repository says that evaluation answers must not be complex structures. It rules out a list of values, a complex object, a list of IDs or strings, and natural language text. There is an exception with conditions attached: such an answer is allowed only if it can be straightforwardly verified by direct string comparison and can be realistically reproduced, and it should be unlikely that an LLM would return the same list in any other order or format.